Every quarter a fishing-fleet manager receives a long catch report as a PDF and would like a short version before the harbour meeting. His nephew offers to write a small Rust program, and starts by hunting for a way to paste the document's contents into a prompt.

The Files API in the Anthropic Rust SDK offers a shorter route: upload the PDF, then reference its ID in a message to Claude. No beta header is involved.

```rust
use anthropic::Upload;
use anthropic::types::messages::{ContentBlockParam, DocumentBlockParam};

let upload = Upload::from_path("report.pdf").await?.content_type("application/pdf");
let file = client.files().upload(upload).await?;

let question = MessageParam::user([
    DocumentBlockParam::from_file_id(&file.id).into(),
    ContentBlockParam::text("Summarize this report."),
]);
let params = MessageCreateParams::new("claude-opus-5-6", [question], 16000);
println!("{}", client.messages().create(params).await?.text());
```

The upload returns a file object, and `file.id` feeds a document block placed ahead of the text prompt. A Messages API request to `claude-opus-5-6` carries both blocks, and `.text()` provides the summary to print.